A brewery's keg-tracking agent on Claude Managed Agents logs in to its distributor's API by sending a client secret and getting back a short-lived pass. The developer put the secret in a vault, the Managed Agents credential store, as an `environment_variable` credential and assumed the whole login was now hidden from the agent's code.

Only half of it is hidden. The sandbox holds an opaque placeholder, and the real secret replaces it as the request leaves. That substitution is outbound only. The distributor's reply isn't redacted, so the session token from an OAuth client-credentials grant, or from any similar secret-for-token exchange, arrives readable in the sandbox.

Run the exchange in your own application instead, then store the resulting token in the vault as the credential's `secret_value`. The agent then works with a placeholder for the token. These credentials need Anthropic-managed egress and aren't supported with self-hosted sandboxes.